A test suite for a 3D-print shop's job assistant asserts that every "not found" reply begins with the same word, and one test keeps failing when the assistant tries to read a file that isn't there. The assistant uses the Claude API's memory tool, whose commands the application runs against files under `/memories`. The failing case is `view`, the command that shows a directory or a file. Its recommended string for a nonexistent file or directory has no prefix:

```text
The path {path} does not exist. Please provide a valid path.
```

The missing-path strings for `str_replace`, `insert`, `delete` and `rename` all open with "Error:", and `view` is the exception. A test that follows the recommended strings should allow for that. The strings are recommendations, so an application can return other text, and `is_error: true` on the tool result marks the failure.